**Which part of Valuation Reviewer writes the output, and what file should I look for?**

The `publisher` tier does the writing. The Valuation Reviewer managed-agent template in anthropics/financial-services labels it the Write-holder, and its tools are `Read`, `Write` and `Edit`. It has no connectors, and it does not touch the untrusted GP-provided valuation packages. The file it produces is:

```
./out/lp-pack-<fund>.xlsx
```

Here `<fund>` is a placeholder in the path. Among the template's three tiers, `publisher` is the only one whose tool list includes `Write` and `Edit`.